# Briefing: Recording Removal, User and Webinar Events in Zoom WebSockets

**Subject.** Part of the event catalog in the WebSockets reference of the Zoom plugin, a partner-built Claude plugin hosted in Anthropic's knowledge-work-plugins GitHub repository. Each Zoom WebSocket message names its type in an `event` string, and the names below are those strings.

**Removing and restoring recordings.** The reference separates trash from permanent deletion. A recording sent to trash produces `recording.trashed`, one brought back from trash produces `recording.recovered`, and one deleted permanently produces `recording.deleted`.

**Account users.** Five events track users. Adding a new user to the account fires `user.created`, changing a user's details fires `user.updated`, and removing a user from the account fires `user.deleted`. Deactivation and activation have their own events, `user.deactivated` and `user.activated`.

**Webinars.** Six names appear in this group:

- `webinar.created`
- `webinar.updated`
- `webinar.deleted`
- `webinar.started`
- `webinar.ended`
- `webinar.registration_created`

The first five are listed by name only. The sixth, `webinar.registration_created`, is the one webinar event that the Zoom plugin's reference documents with a trigger description and a sample payload. It fires when someone registers for a webinar, and its `payload.object` identifies the webinar by `id` and `uuid` and describes the attendee in a nested `registrant` object.

**Shared envelope.** All of these events follow the common structure of `event`, `event_ts` (a Unix timestamp in milliseconds), `payload.account_id` and `payload.object`.